**Q: I believe the business-pulse skill in Anthropic's Small Business plugin waits a full week before warning me about a contract nobody has signed. Is it 7 days?**

It's shorter than that: the threshold is more than 3 days. With DocuSign connected, the business-pulse skill calls `getEnvelopes` filtered to sent status, which returns envelopes (DocuSign's packages of documents sent for signature) that have gone out. Any envelope sitting unsigned for more than 3 days is flagged by name, so the report tells you which one is waiting. These flags appear in the Signatures section, which is omitted entirely when DocuSign isn't connected.